Deploying a Model Context Protocol (MCP) server to Cloudflare Workers, Deno or Bun needs a one-line mount in v2 of the MCP TypeScript SDK, because `createMcpHandler` already returns a web-standard handler: `export default handler`. The deployer should add Host/Origin header checks ahead of it, following the SDK's web-standard serving docs. Projects on a framework other than Express have their own packages: Hono apps use `@modelcontextprotocol/hono`, and Fastify apps use `@modelcontextprotocol/fastify`.

```typescript
import { createMcpHandler } from "@modelcontextprotocol/server";

const handler = createMcpHandler(createServer);
export default handler;
```